Scheduled deployments and environment variables in vaults are two features Anthropic announced for Claude Managed Agents. The first runs an agent on a schedule so routine work gets done automatically. The second gives agents secure access to command-line (CLI) tools and other authenticated services. At announcement, Anthropic released both in public beta on the Claude Platform.